**Four mistaken assumptions about Claude Platform on AWS**

Access to Claude Platform on AWS runs through an AWS account, which leads newcomers to some wrong conclusions.

**"AWS runs the models and processes my prompts."** Anthropic operates this offering and acts as data processor for inference inputs and outputs. AWS-operated Claude is a different product, Claude in Amazon Bedrock (`bedrock-mantle`), and it is the one to choose if AWS has to be the only data processor.

**"The Claude Console is unavailable to me because I came in through AWS."** Customers of Claude Platform on AWS do use the Claude Console, where they can view usage, cost, and workspaces. The sign-in path goes through the AWS Console.

**"A managed policy lets my role request web identity tokens for any purpose."** The platform's gateway calls AWS STS as the requesting principal to get a token that it forwards to Anthropic, which is why callers need `sts:GetWebIdentityToken`. The AWS managed IAM policies `AnthropicReadOnlyAccess`, `AnthropicFullAccess`, and `AnthropicLimitedAccess` limit that permission. They allow the action only if the gateway is the caller and the audience it names is `https://platform.claude.com` or `https://api.anthropic.com`.

**"The model I launch on will always be there."** Older Claude models are regularly retired by Anthropic as safer and more capable models are released. Anthropic publishes its API deprecations together with recommended replacements, so a team can look up what to move to.